Tomás leads a marketing team that drafts campaign briefs together in Claude Docs and also reaches those documents from connected tools. The week after his company limited Claude to approved networks, a copywriter working from home could neither join the live editing session nor get to the brief from a connected tool.

Both symptoms match IP allowlisting, an Enterprise-only Claude feature that restricts access to approved IP addresses. When it is on, live editing and collaboration in Claude Docs are available only from allowlisted IP addresses, and so is access to Claude Docs from connected tools. Using a connected tool is therefore not a way around the restriction. The copywriter needs to work from an allowlisted address, such as an office or a listed VPN exit point, and should contact the IT administrator if the block seems mistaken.